A hook in a Claude Code mod (a plugin extension built on `$` calls) may need to know which subagent or which tool call asked. Since version 2.1.333, the events of a mod's noun answer that with `agentId` and `tool_use_id`. The same release put `pluginId`, and `isOfficial` where applicable, on the origin of the `$` calls a mod makes itself, so a test doing an exact comparison of that origin must include those additions. All four fields sit on `next.origin`.